Elena Luneva, Chief Product Officer at the recruiting platform Braintrust, described how large the application problem can be for popular roles. In Anthropic's case study of Braintrust she said that "over 800 applicants might apply to a role, and only 10% are real." That overwhelming volume made it hard for the company to match quality candidates with opportunities efficiently.